**Stopping a Python agent query at a dollar amount**

A query in the Python Agent SDK can be halted once its estimated cost hits a USD figure. The estimate is computed on the client side and may overshoot the figure, so choose a number below the most you are willing to spend. When a session is resumed, its restored totals are left out, and the check covers what the current call spends. The option that does this is `max_budget_usd` on `ClaudeAgentOptions`, which is `None` until given a float.

```python
from claude_agent_sdk import ClaudeAgentOptions


def resumed_options(session: str) -> ClaudeAgentOptions:
    # Earlier spend in the session doesn't count toward 1.5
    return ClaudeAgentOptions(resume=session, max_budget_usd=1.5)
```